Asked during setup how busy a typical month is, a startup's part-time counsel hesitates. She sees only a handful of IP matters and worries that a low number will lock her out of something.

It will not. The cold-start interview of the ip-legal plugin, in Anthropic's claude-for-legal repository, follows up once in Part 1: "how much IP work lands on your desk in a typical month?" A rough figure is enough, covering whatever dominates, such as clearance requests, enforcement matters, portfolio actions or clause reviews. The skill tells Claude to record the answer in the practice profile "as context, not a gate." Volume affects the cadence of the ip-renewal-watcher agent, meaning how often it runs. It does not affect the posture questions, so she is asked the same ones whether her number is high or low.